**`pricing:` in `gateway.yaml` (Claude apps gateway)**

The `pricing:` key in the Claude apps gateway's `gateway.yaml` gained a client-side effect in Claude Code 2.1.268 (September 10, 2026). With the key set, signed-in Claude Code clients received the same rates through managed settings. As a result, the figures shown by the `/cost` command and reported in telemetry matched the gateway's spend meter. The behavior depended on two conditions: `pricing:` had to be set, and the client had to be signed in.